**Errors when counting a request that continues a paused turn**

Resumption, the continuing of a paused turn, has its own group of error codes on the Claude API's beta token counting endpoint (`POST /v1/messages/count_tokens`). A 529 status in this group pairs with `resumption_token_check_unavailable`. A 400 status pairs with `resumption_token_unusable`, `resumption_token_required`, `resumption_token_invalid` or `resumption_request_changed`. Your client finds the code by reading `error.details.error_code` from the error body.